A sell-side associate missed a company's latest results call and has ten minutes before a client asks what mattered. On an equity research tear sheet built with the S&P Global plugin's tear-sheet skill, from the `anthropics/financial-services` repository, the place to look is Recent Earnings Highlights. It states the quarter and date, in a form such as "Q3 FY2025 — October 2025", and then gives 3-4 bullets.

The bullets are written with an investment lens, since the skill holds that this audience wants segment-level specifics, not strategic themes. Besides any guidance and the headline result, they cover two things. One is segment-level performance, meaning which business lines accelerated or decelerated. The other is margin trajectory, meaning any commentary on cost structure or profitability trends. The underlying material comes from a query on the most recent earnings call's key takeaways and guidance.